**Entering plan mode in Claude Code**

Plan mode, the Claude Code mode in which Claude can read files and run shell commands but can't edit files, is entered from the keyboard. Press Shift + Tab until the status bar shows "plan mode on". The shortcut cycles, so watch the status bar and stop when that text appears. After that, write a prompt describing what Claude should figure out.